**How to change Zoom Phone call handling settings, following the Zoom Plugin's pattern**

The phone skill of the Zoom Plugin, a Claude plugin for Zoom integrations, recommends five steps for changing how a Zoom Phone extension handles calls.

1. **Read what is there now.** Take a snapshot of the current settings with `GET`. This endpoint has no `{settingType}` segment in its path:

   ```
   GET /phone/extension/{extensionId}/call_handling/settings
   ```

2. **Build small payloads.** Write typed patch payloads, organized by subsetting, which is the reference's word for one part of the call handling configuration. The other two endpoints in the family both name a setting type at the end of the path:

   ```
   POST /phone/extension/{extensionId}/call_handling/settings/{settingType}
   PATCH /phone/extension/{extensionId}/call_handling/settings/{settingType}
   ```

3. **Keep the hours apart.** Business hours, closed hours and holiday hours should each be updated independently of the others.

4. **Check outside numbers.** Validate that any external phone number follows E.164 formatting.

5. **Keep a way back.** Store the previous settings so that the change can be rolled back.

One further safeguard sits outside the numbered steps. The reference advises keeping a validator on the server side whose job is to reject malformed call-handling payloads before the API call is made. The timing is part of the advice: the check runs first, so a payload that fails it is never sent to the `POST` or `PATCH` endpoint.